**`anthropic-beta` values and the Claude apps gateway**

`anthropic-beta` values sent by the Claude Code CLI are delivered by the Claude apps gateway to every upstream, meaning every model provider the gateway routes to. Operators of this self-hosted gateway therefore don't maintain a beta allowlist. Forwarding these values doesn't make every feature available, though. First-party-only optimizations, such as global cache scope and token-efficient tools, remain unavailable because the CLI doesn't enable them on gateway sessions.